**iOS Simulator pane: checking the Xcode setup**

The iOS Simulator pane in Claude Code Desktop (public beta on macOS) relies on Apple's simulator tooling, which the desktop app doesn't bundle. If the pane doesn't open when Claude runs your app, verify that Xcode is installed, that the iOS simulators are installed with it, and that the Xcode version is a recommended one. The recommended versions are Xcode 26.x and Xcode 27, and the pane works with either.